A prompt cache hit rate of 90–99% is the range that a commerce agent should be designed for from the outset, because the best deployments observed by Ali Shazal and Matthew Koen ran at that level. Caching helped with speed as well as cost in their experience, with cached token reads around 1.5 to 2x faster at ~100k tokens and the gain scaling relatively linearly with more tokens. Both figures are the authors' own observations, given in Anthropic's commerce agents guide of September 2, 2026.